Scanning new sign-ups for a birdwatching journal, a developer spots addresses ending in `privaterelay.appleid.com` and `private.icloud.com` and wonders whether the weekly sightings digest will arrive.

It might not. In signing in with Claude, which is in beta, the ID token's `email` claim is the address on the person's Claude account, and that can be an Apple relay address on either of those domains. Messages that the app sends might not reach it. The journal should ask these members for a contact address and send the digest there.

The claim is present only when the authorization request includes the `email` scope, which needs `openid`, so the request sends `openid email`. Without the `email` scope, the ID token carries no address at all.